Two marketplaces can both have no default that anyone chose and still report different values through the Claude Enterprise Plugins API. An organization marketplace whose default was never set shows `not_available`, and that value applies organization-wide to each of its plugins without their own setting. A personal marketplace, one belonging to a member, shows `null` instead. The field that carries either value on the `plugin_marketplace` object is `default_installation_preference`.